**Retention period for Claude Tag sessions**, the Enterprise plan setting for deleting inactive sessions in Slack, doesn't cover the earlier Claude in Slack. It also doesn't cover one-to-one direct message sessions that a member starts while their Claude account is connected through another organization or a personal plan. Some sessions can stay past the period too. Examples are sessions from early access, runs of older routines, and coding sessions that Claude starts on a member's own account from a direct message.